The `custom_id` field labels each request submitted through Claude's Message Batches API, and its value has to meet three rules. It must be unique, it must be between 1 and 64 characters long, and it may contain only alphanumeric characters, hyphens and underscores. The exact pattern is:

```
^[a-zA-Z0-9_-]{1,64}$
```

Values such as `my-first-request` and `eval_case_0042` match. An empty string does not, and neither does `case#42` or a 65-character string.